**Why a scripted MCP Inspector CLI run fails with `auth_required`**

If the MCP Inspector CLI runs with a non-TTY stdin, needs more scopes, and receives no input for 5 seconds, it stops with `auth_required`. That outcome is not the same as declining, which happens on `N` or on EOF without an answer. To approve from a script, pipe in `y`, as with `echo y | ...`, making sure the input ends in a newline or stdin closes. The question being answered, written to stderr, is the step-up prompt: `Proceed with step-up authorization? [y/N]`.